**Q: A friend told me that Claude's Microsoft connector never copies files anywhere, it just reads them live. Is that fully true for my personal OneDrive and email attachments?**

Only partly. For personal Microsoft accounts, which can be connected on Free, Pro, Max, and Ultra plans, Claude's Microsoft 365 connector does retrieve data on demand, and it doesn't cache file content. The exception your friend missed concerns some files and email attachments. For those, Claude can request the original through the connector and save a copy outside Microsoft 365, either in the cloud environment or on the computer where Claude is running. That capability is rolling out gradually and isn't available to everyone, so your account may not have it yet.